Priya is building a scheduling assistant for a veterinary clinic, using Claude through Google Cloud's Vertex AI. She described a function called `get_current_datetime` to Claude, asked "What's the current time?", and expected a clock reading. The response contained no time at all, only a request to call her function, and she assumed something had broken.

Nothing had. In Claude's tool use workflow, a tool is a function that lives in the developer's own code. Claude asks for it with a tool use block, but the running is left to Priya's server. Her code has to execute `get_current_datetime` and then send the output back to Claude in a follow-up request. That return trip completes the workflow, because it gives Claude the information it requested in order to answer the question.